**Q: My reference photo is named alex_intro.png. I assume Claude, using the QuickDesign skill, won't guess "he" or "she" from that name. Right?**

Right. The QuickDesign skill (quickdesign plugin, anthropics/claude-plugins-community) tells Claude never to infer gender from filenames or first-name guesses, and notes that a file called "alex_intro.png" might be male or female. The default in video prompts is the neutral `The person says: "..."`. Claude switches to `She says: "..."` or `He says: "..."` only when the reference image or your brief makes the gender unambiguous, as with "woman in glasses" or "my female avatar". The skill's reasoning is that user-supplied reference images could be male, female, neutral or even non-human, so hardcoding `He says` is a real bug when the reference is a woman.